# Test plan for an Anthropic PHP SDK middleware

Middleware is application code that the Anthropic PHP SDK runs around each HTTP request; it calls `$next` to continue down the chain and send the request. These cases cover the runtime rules that a new middleware most needs to respect.

**Case 1: invocation count.** Arrange for the first attempt to fail with a retried error and the second to succeed. Expect two executions from one method call, since middleware lives inside the SDK's retry loop and runs per HTTP attempt.

**Case 2: error status.** Produce a 4xx or 5xx reply. Expect `$next` to hand it back as a normal response that can be examined or swapped for another. The SDK's typed exceptions are thrown only after the whole chain has returned.

**Case 3: ordinary exception.** Throw an application exception from the middleware. Expect the caller to receive it unchanged.

**Case 4: `Anthropic\Core\Exceptions\RetryableException`.** Throw it on every attempt. Expect the SDK to retry, then to throw that same exception unchanged when the retries are used up.

**Case 5: PSR-18 `ClientExceptionInterface`.** Throw an exception of this type. The SDK counts it as a connection error, so assert on `APIConnectionException` rather than on the original class.

**Case 6: body consumed.** If the middleware reads the response body, confirm that the SDK still decodes the result. That requires rewinding the body or returning `$response->withBody(...)` with a new one.

**Case 7: stream.** Call `$client->messages->createStream(...)`. Confirm that the middleware leaves the body unread, because a streaming body cannot be rewound.